# Briefing: Failure Checks in the Zoom Plugin's Windows Chat Code

The C++ chat example for the Zoom Windows Meeting SDK, part of the partner-built Zoom plugin in Anthropic's knowledge-work-plugins GitHub repository, guards its calls in three ways: by timing, by null checks and by return codes.

**Timing.** The complete integration example initializes chat only once the app is in the meeting. Its `onMeetingStatusChanged(MeetingStatus status, int iResult)` callback tests for `MEETING_STATUS_INMEETING`, and only then is the chat controller initialized and a greeting sent to all participants.

**Null pointer from the service.** The `IMeetingChatController` comes from the `IMeetingService`. When none is returned, initialization logs an error and stops:

```cpp
g_chatController = meetingService->GetMeetingChatController();
if (!g_chatController) {
    std::cerr << "Failed to get chat controller" << std::endl;
    return;
}
```

**Return code from registration.** Chat events go to a listener object. The example's `MeetingChatEventListener` implements the `IMeetingChatCtrlEvent` interface and is registered through `SetEvent`, whose `SDKError` result is tested:

```cpp
SDKError err = g_chatController->SetEvent(g_chatListener);
if (err != SDKERR_SUCCESS) {
    std::cerr << "Failed to set chat event listener: " << err << std::endl;
    return;
}
```

**Return code from sending.** `IMeetingChatController::SendChatMsgTo(IChatMsgInfo*)` also returns an `SDKError`, and the example reads `SDKERR_SUCCESS` as meaning that the message was sent. Its `sendMessageToAll` function reports both outcomes:

```cpp
SDKError err = g_chatController->SendChatMsgTo(msgInfo);
if (err == SDKERR_SUCCESS) {
    std::cout << "Message sent successfully" << std::endl;
} else {
    std::cerr << "Failed to send message: " << err << std::endl;
}
```